To reword one line of instructions for a museum's audio-guide scriptwriter, a developer has been resending its whole configuration and keeping a revision counter in a spreadsheet.

Both habits are unnecessary with Claude Managed Agents (beta), where the scriptwriter is an agent: a reusable, versioned configuration. An update preserves every field left out of the request, so only the changed ones need sending. When the configuration does change, the platform generates a new version itself. In the Python SDK:

```python
updated_agent = client.beta.agents.update(
    agent.id,
    version=agent.version,
    system="You write short audio-guide scripts for gallery visitors.",
)

print(f"New version: {updated_agent.version}")
```

The agent's `name`, `model` and `tools` stay as they were, since the call doesn't mention them. One limit applies: if the agent has been archived, the API rejects the update.